**Checking what automated runs consume**

To see how much of your Claude subscription has been used, open claude.ai/settings/usage. Work that runs in the cloud on a schedule, on an API call or on a GitHub event counts against the subscription just as an interactive session would. In Claude Code, that automated work comes from cloud scheduled tasks, a research preview feature whose limits may change and whose earlier name was routines.